**The Encryption keys section on Claude Platform on AWS**

**Encryption keys** is a section of the Claude Console **Data retention** page (`platform.claude.com/data-controls/retention`) where a user with the Admin role registers AWS KMS keys for Claude Platform on AWS. It is shown while **Organization** is selected in the dropdown menu at the top of the page. To attach a registered key to a workspace, select the workspace in that dropdown, then select the key under **Encryption key**.